**My manager asks, "How much better is it?" What's the honest answer?**

*We finished several `/claude-api hillclimb` rounds on our Claude app. The cases we studied along the way improved a lot, and I'd love to show that jump.*

Give your manager the test-set delta: the difference between the app's test-set score now and its test-set score at the starting point. That is the number that matters when hill-climbing against a fixed eval ends. The jump on the cases you read while iterating is part of the process of getting there, and it isn't the result. Those are the cases your changes were tuned on, and scoring on them is how people fool themselves.